A volunteer maintaining a food bank's scheduling site gets to it only on weekends. Last Saturday the agent worked out a quirk in how shifts are stored, and he doesn't want that discovery lost by next Saturday. The example CLAUDE.md for Claude Code in Anthropic's repository anthropics/cwc-long-running-agents has a rule headed "Keep `PROGRESS.md` current." `PROGRESS.md` is the handoff note that one session leaves for the next. After each completed item, Claude is told to update it in three ways: check off what is done, add what it learned, and note what is next. The reason given is that "Future sessions read this file cold." The storage quirk counts as something learned, so under these conventions it goes into the file once that item is complete.